**Q: I run several local MCP servers in Claude Desktop. What exactly transfers in the export, and can I just click through the import?**

For Claude for Government, the export zip file includes the commands and arguments of local MCP servers that you added under **Settings > Developer**, if your organization allows them.

Don't click through without reading. On the new computer, click **Add** only if you recognize every command, because the servers start right away. After that, enter each server's environment variable values again. Since arguments are in the file and the file isn't encrypted, any password or key written in a server's arguments is readable by whoever holds the zip file.